A .NET helpdesk tool that drafts ticket replies with Claude crashes at startup after an upgrade. Its setup line fills in both secrets from the configuration file.

In the Anthropic C# SDK v13, which uses API version `2026-10-21`, a client holds one credential: `ApiKey`, `AuthToken` or `ClientOptions.Credentials`. Setting a second one throws an `ArgumentException`. The fix is to keep only the credential the tool needs:

```csharp
// v12 sent both; v13 throws an ArgumentException
AnthropicClient client = new() { ApiKey = apiKey, AuthToken = token };

// v13
AnthropicClient client = new() { AuthToken = token };
```

A property set to `null` is not counted as a credential. That matters if the tool builds its own `ClientOptions` object and later changes how it signs in. When moving from a key to a token there, set `ApiKey` to `null` first and assign `AuthToken` afterward.